A biostatistician plans to look at trial data twice before the end and needs rules for stopping that do not raise the chance of a false positive. The clinical-trial-protocol skill in Anthropic's life-sciences repository sets one interim method per purpose. For efficacy, it uses a group sequential design with O'Brien-Fleming or Lan-DeMets alpha spending, which keeps overall alpha at 0.05. For futility, it uses a conditional power approach and stops the trial if that power falls below a threshold, with 20% given as an example. For safety, the data and safety monitoring board (DSMB) reviews unblinded data with no formal boundary. Confidence intervals and p-values are adjusted for the multiple looks, and estimates are adjusted for early stopping bias if applicable.